Comparing four vendors is four separate pieces of research, and a Claude agent that handles them in sequence makes the user wait for the sum. When subtasks are independent like this, the Claude API lever is parallel subagents, with model and effort chosen separately for each. Cost can rise alongside the speedup. Context is read once per subagent, and a cache isn't shared among requests that go out together.